**Three settings are not a lock**

Before rolling out Claude Desktop Code sessions, an IT administrator finds production credentials on a shared build machine, readable by every developer's login. She plans to cover them with Claude Desktop's configuration and leave the files where they are.

Each available control has gaps. A `Read(…)` rule in `disabledBuiltinTools` applies to Claude's file tools and only partly to shell commands. `blockReadsOutsideWorkingDirectories`, which limits reads outside the session's folder and allowed roots, can be weakened by users in their own Claude Code settings. The sandbox that limits shell commands doesn't cover hooks that run a command or local (stdio) MCP servers, and Claude Code doesn't sandbox shell commands on Windows devices.

She should not rely on a `Read(…)` rule, the read block, or the sandbox alone. The credentials should be kept where the users' OS accounts can't read them.